**Where the data behind the Claude Cookbooks latency notebook is kept**

Anyone who wants to check the numbers behind the latency optimization notebook in the Claude Cookbooks can read the individual task attempts, which are stored one per line. They are spread over three files named `sweep.jsonl`, `baseline.jsonl` and `race.jsonl`. These sit together in the `latency_optimization/results` folder of the anthropics/claude-cookbooks repository on GitHub.